The `supplier-quote-request` skill in Anthropic's Claude for Manufacturing plugin attaches commercial terms to the request for quote that a plant sends its suppliers. This happens in Step 5 of its workflow. The terms are taken from the plant's configured standard, and they cover five areas: payment, freight, packaging, liability and tooling ownership.